**Choosing a display resolution for Claude's computer use tool**

When you create the virtual display that Claude will control through the computer use tool, pick the resolution by the kind of work involved.

- **General desktop tasks:** 1024x768 or 1280x720.
- **Web applications:** 1280x800 or 1366x768.
- **Anything above 1920x1080:** avoid it, because it can cause performance issues. If you do run at a higher resolution, make sure that coordinates are scaled accurately between the screenshot and the screen.

The 1920x1080 mark matters for a second reason. Once a Claude API request carries more than 20 images, a stricter cap on every image's width and height applies. Long computer use sessions accumulate screenshots, and those of 1920x1080 or smaller fit the stricter cap. If your captures exceed it, resize them before the first time you send them. An application that prunes old screenshots from its history can also prune frequently enough to hold the count at 20 images or fewer.

Larger displays are technically possible on newer models. Claude Opus 4.7 and later, a group that includes all models supporting `computer_toolset_20260801`, take images up to 2,576 pixels on the long edge and 4,784 visual tokens, calculated as `⌈width / 28⌉ × ⌈height / 28⌉`. That is around 3.75 megapixels, though sizing for these models should target the token figure. The recommended resolutions all sit well below it: 1280x720 works out to 46 × 26 = 1,196 visual tokens.

Whichever resolution you select, return each screenshot as base64-encoded PNG or JPEG, think about compressing the big ones for speed, and add useful context such as when the capture was taken or what state the display was in.